Which models can pair a fixed `budget_tokens` budget with thinking between tool calls on Claude Platform? In the Opus line, Claude Opus 4, Opus 4.1, and Opus 4.5 can, while Claude Opus 4.6 can't and needs adaptive thinking for it. In the Sonnet line, Claude Sonnet 4, Sonnet 4.5, and Sonnet 4.6 can, although Sonnet 4.6 requests should use adaptive thinking because this use is deprecated there. Claude Haiku 4.5 can as well. Each of these extended thinking requests must send the `interleaved-thinking-2025-05-14` beta.